**Q: My first `TRIAGE_REPORT.md` came back from the Sentry triage quickstart. How do I tell whether it's any good?**

The setup checklist in the quickstart's `skill.md` (`managed-agents/sentry` in anthropics/claude-quickstarts) has five checks. The searches should be constrained to the organization and project you selected. The top issues should be ranked by users affected. The status of Seer, Sentry's root-cause analysis feature, should be stated explicitly. Each top issue should carry one of two labels, **Seer RCA** or **Model hypothesis**. Finally, the run should have changed nothing: no issue state, no code, and no pull request.